For a three-month pilot, a tenant administrator named Wen wants every organization in her Claude for Government tenant on one session idle timeout. The fisheries organization has its own value of 15 minutes, and she plans to write it down so that she can restore it by hand later.

No note is needed. When Wen expands the setting on the tenant Config page, enters 30 minutes, chooses **Must use this value** and saves, she creates a lock, which stops lower levels from changing the setting. While the lock is in place, any value a lower level had previously set is ignored, so fisheries staff get 30 minutes.

If she removes the lock after the pilot, the organization's 15 minutes comes back into effect. She should expect old lower-level values to return at that moment.